Two requests reach a nonprofit's administrator on the same day. A program director wants to try having Claude coordinate her grant work across several threads. The training lead wants to make an onboarding project available to every employee.

These map to two different capabilities in Claude Enterprise custom roles. Projects (beta) lets members use the new version of projects, where Claude coordinates work across threads, so it fits the director. Public projects lets members share projects with everyone in the organization, so it fits the training lead.

The administrator grants each capability in the relevant custom role at Organization settings > Roles. The features need to be enabled at the organization level, and both people need the "Custom" role. The new version of projects (beta) can't be shared, so the onboarding project shouldn't be built there.